**No more pasting JSON into an online checker**

Marguerite runs operations for an online shop and uses a Claude API prompt to produce JSON product records. To test prompt changes, she copies each response into a web-based checker by hand, which takes an afternoon for a few dozen cases.

A JSON syntax validator, one of the helper functions in code-based grading, does this inside her Python evaluation script. Code-based grading scores generated code by checking programmatically whether it parses. The `validate_json` function calls `json.loads` on the stripped output inside a `try` block, returns 10 when loading succeeds, and returns 0 when `json.JSONDecodeError` is raised:

```python
import json

def validate_json(text):
    try:
        json.loads(text.strip())
        return 10
    except json.JSONDecodeError:
        return 0
```

This score reports whether the text parses as JSON. Whether the record accurately answers the task is evaluated separately by a model grader.